**Q: Our studio has built its own workflows over years of Unreal development, and they don't always match the usual approach. Can the Unreal Engine Skills plugin be adapted to them, or are we stuck with its defaults?**

It can be adapted. Unreal Engine Skills, the Claude Code plugin for controlling Unreal Editor through the Model Context Protocol (MCP), supports project-specific Agent Skills. Its claude.com marketplace listing says these skills override defaults for custom studio workflows. Out of the box, the plugin's SessionStart hook detects an Unreal project and injects context so Claude defaults to Unreal Engine conventions such as UObject patterns, Slate UI and UHT reflection.